`chatway-real-time-events` is a skill in the WooCommerce Customer Support by Chatway plugin, which is listed in the Claude marketplace. It subscribes to Chatway MCP Events and handles the event callbacks that come in. Examples of those callbacks are new conversations, visitor messages, assignments, resolutions and human handoff requests. It is one of the plugin's six skills.